An architecture firm keeps decades of drawings searchable through an MCP server on its office network. Its drafting agent already runs sessions in a sandbox that the firm hosts itself, and the developer wants the agent to search those drawings.

Claude Managed Agents (beta, header `managed-agents-2026-04-01`) has a route for this setup. A custom tool is a user-defined operation that runs on your side and not as one of the built-in tools. For sessions in a self-hosted sandbox, the environment worker can serve custom tools from the sandbox, and those tools may wrap an MCP server inside your network.

The firm defines a custom tool, say `drawings_search`, that wraps the archive's MCP server, and has the environment worker serve it. This option applies to sessions that run in a self-hosted sandbox. The name can't begin with `mcp__`, since a request with such a new custom tool name returns a 400 error.